`credential_host_restricted` means that a host listed for a credential is blocked by one of your bundles. It comes from the Claude Tag API, in beta for Claude Enterprise organizations, where a bundle holds credentials (secrets added to Claude's requests to listed hosts) and domain entries that allow or block hosts. There are two ways forward: leave that host out of the credential, or find out why it's blocked before you change the blocking entry. Some entries can't be changed through the API and can be changed only in claude.ai.